**Q: A colleague sent me a Meta Ad Library link for a brand. Can I paste the whole link into `quickdesign spy add`?**

Avoid that for now. The QuickDesign skill in the claude-plugins-community repository reports that passing a full Meta Ad Library URL has been observed to create garbage entries in Spy Brands, QuickDesign's competitor ad library, where the URL itself becomes the brand's slug. The cause is in QuickDesign's backend, called the BFF: its `extractPageId()` parser doesn't cleanly extract `view_all_page_id` from query strings.

The workaround is to read the `view_all_page_id=...` value out of the link yourself and pass only that number to the CLI. For a URL containing `?...&view_all_page_id=155577444523958`, you would run:

```bash
quickdesign spy add 155577444523958
```